**The "put the new certificate in use" step**

Putting the new certificate in use is the step that follows a renewal of a Claude Enterprise MCP tunnel's server certificate by the setup component. What it involves depends on the deployment. On Helm, delete every pod that is still in `Init` so that it restarts. On Docker Compose, where renewal runs on the first host, copy the new certificate to any added hosts.